What a contracts team says its positions are and what it ends up signing can differ. During setup of Anthropic's commercial-legal plugin, Claude is directed to record those gaps: it reads the signed agreements supplied as seed documents, pulls out the playbook positions they really show, and notes each delta from the stated positions. This instruction is a step of the cold-start-interview skill in the GitHub repository anthropics/claude-for-legal.